During a switch of identity providers, a backend developer writes a report listing each company-login connection for Claude and what kind it was. The "kind" column fills in when a connection is turned on, but stays blank when one is turned off or removed.

That matches how the Claude Compliance API shapes its single sign-on (SSO) activities in `GET /v1/compliance/activities`. The types `org_sso_connection_activated`, `org_sso_connection_deactivated` and `org_sso_connection_deleted` each carry `connection_id`, which identifies the SSO connection. Of the three, only `org_sso_connection_activated` also has `connection_type`, with values such as "OktaSAML" or "GenericOIDC".

To fill the column, she can look for the activation activity with the same `connection_id` and copy its `connection_type`. Both fields are optional and nullable, so the report needs a fallback for activities in which either is missing or null.